**I assumed Claude Academy's AI course for teachers was written without any input from the education world. Was anyone from teaching involved?**

That assumption doesn't hold for "AI Fluency for pK–12 educators." The course was created in partnership with Teach For America. It is the first course under "Start here" in Claude Academy's Claude for K-12 collection, and it helps pK-12 educators build practical AI fluency through the 4D Framework, with an emphasis on supporting student learning while staying true to educators' mission and values. If a colleague asks who partnered on it, Teach For America is the organization to name.